**Q: Where in the response do I find token counts per advisor consult? I want to chart them against my cap.**

Look in `usage.iterations` on the Claude Messages API response. With the advisor tool (type `advisor_20260301`, beta), each call from the executor model to the advisor model has a corresponding `advisor_message` entry there. Read `output_tokens` on that entry and compare it with the `max_tokens` value you set on the advisor tool definition.

The per-entry figure is the right one to chart, because the cap applies to every advisor call independently and is not shared across calls in a request. With a cap of 2048, an entry reporting 700 `output_tokens` had ample room, while one near 2048 came close to the limit.